**Q: What copyright rights am I handing over when I contribute to Claude for Legal, and to whom?**

Section 2, Grant of Copyright License, of the Claude for Legal Individual Contributor License Agreement v2.2 answers this. The license goes to Anthropic, PBC and to recipients of software that Anthropic distributes. Its terms are "perpetual, worldwide, non-exclusive, no-charge, royalty-free, irrevocable". Licensees may reproduce your Contributions, prepare derivative works of them, publicly display them, publicly perform them, sublicense them, and distribute them. Those rights are granted over your Contributions "and such derivative works". The grant is made subject to the terms and conditions of the agreement.